**Same type name, different module: adapting a Rust request for compaction**

Converting an ordinary Claude API request into one that uses compaction (a beta feature) changes more than the settings in a Rust program. The call moves from `client.messages()` to `client.beta().messages().create(&params).await?`. User turns are written with `BetaMessageParam::user` in place of `MessageParam::user`. The parameter type keeps its name, which makes the import easy to miss: the version in `anthropic::types::messages` is the wrong one here, and the one to use sits in `anthropic::types::beta::messages`.

```rust
use anthropic::types::beta::messages::{BetaMessageParam, MessageCreateParams};

let params = MessageCreateParams::new("claude-opus-5-6", [BetaMessageParam::user("Hello")], 16000);
```

The compaction header and edit are then chained onto `params`.